**Labeling Claude API failures in a log**

Logging both the HTTP status and the error type keeps Claude API failures distinguishable. On the client-error side, 400 maps to `invalid_request_error`, 401 to `authentication_error`, 402 to `billing_error`, 403 to `permission_error`, 404 to `not_found_error`, 409 to `conflict_error`, 413 to `request_too_large` and 429 to `rate_limit_error`. On the server side, 500 maps to `api_error`, 504 to `timeout_error` and 529 to `overloaded_error`. A lookup from status alone can mislabel a failure, since an unlisted 4XX status might carry `invalid_request_error` and a timeout can arrive under a status such as 500.